**Recognized and unrecognized `Mcp-Param-{Name}` headers**

An `Mcp-Param-{Name}` header mirrors a tool parameter in the Model Context Protocol (MCP) Streamable HTTP transport, and its handling in protocol version 2026-07-28 depends on whether the receiver recognizes it. An intermediate server that does not recognize the header MUST forward it and otherwise ignore it, as the HTTP Semantics RFC (RFC 9110) requires. A server that does recognize the header MUST reject the request if the header contains invalid characters.